A user who wants Claude to draft email replies, summarize email threads or search an inbox in Gmail needs a link between the two products. On claude.com, the Claude marketplace lists a connector for exactly that purpose, named Gmail. Those three capabilities, drafting replies, summarizing threads and inbox search, are the headline functions that the marketplace gives for connecting Gmail to Claude.